An IT lead at an architecture firm wants Claude to reach a project archive on the internal network. A colleague says to open **Tunnels** under **Organization settings** in claude.ai, but she has no such page, and the link she was sent opens a different settings page.

That page manages MCP tunnels in Claude Enterprise, and two conditions are worth checking first. She must be an Owner in an organization on the Enterprise plan, and the organization must have no compliance configuration that rules out tunnels. If both are true and the page is still absent, the next step is to ask the Anthropic account team for access to MCP tunnels.

A related state can look like a bug. When the **Tunnels** page appears but offers only archiving and revoking, the organization has lost the use of tunnels, and the restricted page is expected.